**If I enable "Include sensitive topics in memory" in Claude, will it go back and save what I said last month? What happens if I change my mind?**

Nothing is saved retroactively. Claude stores sensitive topics only from the point you turn the setting on. Every time it saves one, a notice shows above the message box so you can review it or adjust your settings.

On Claude for iOS or Android, that notice requires the latest app version. With an older version you get no notice, and the sensitive topic isn't saved either.

Changing your mind clears things out: if you decline the notice, or switch the setting off later, Claude removes the sensitive items it had already saved to memory.